A staff accountant does not want to explain how to post a journal entry or run a reconciliation every time he asks Claude for help. In Cowork, the desktop app feature where Claude works on files in a chosen folder, plugins handle this. A plugin is a bundle of skills, which specify how to complete a task, and connectors, which link to data on other platforms. With Anthropic's corporate finance plugin, Claude immediately knows how to complete common workflows like journal entries, variance analyses, and reconciliation, according to Anthropic's February 5, 2026 article on Claude Opus 4.6. If his team works differently from those defaults, he can also build his own plugins to match how he likes to work.